Two friends each run a bakery, and they keep their books in different accounting programs. One of them asks whether she has to switch to her friend's program before Claude can help at tax time. She does not, if hers is Xero or QuickBooks. The Connector Query Guide for the tax-season-organizer skill, part of Anthropic's small-business plugin, treats ledgers (the accounting systems that hold a business's books) as peers, following the plugin's `shared/connector-neutrality.md` file. Its instruction to Claude is to "use whichever is connected." The guide gives each ledger its own queries for US federal tax work. In quarterly mode, Xero and QuickBooks both yield total income, total expenses and net profit for the year to date through the last completed quarter. In year-end mode, both supply contractor payments for the 1099 list.